Output speed and time to finish describe different spans of a Claude API response. Output speed (OTPS) is a rate in tokens per second, taken only between the first token and the last, so the wait before the first token is outside it. Thinking tokens are included in that rate. Time to finish, sometimes called TTLT, is a duration: how long it takes until the response is complete.